**Q: Are any particular charts compulsory for the final report in Anthropic's initiating-coverage skill, or does only the count matter?**

Both matter. The checklist for Task 5 (Report Assembly), in the equity-research plugin of the financial-services repository, verifies that 25-35 chart files from Task 4 exist, that they are accessible and can be opened, and that a chart index has been created. Four charts are mandatory: revenue by product as a stacked area chart, revenue by geography as a stacked bar chart, DCF sensitivity as a heatmap, and a valuation football field. Should this or any other input check fail, the instruction is to stop and complete the missing task first.